On-call staff at a language-learning app get paged twice for each failure of the agent's bulk exercise generation, with identical text both times. The developer suspects duplicate delivery.

The two messages are distinct events, and their order is defined. In Claude Managed Agents (beta), a dynamic workflow run (a multi-thread job for work with many pieces) that ends with `result.type: "error"` sends `workflow_run.error` first, with the same error, and then `workflow_run.status_ended`, whose `result.error` holds it again.

For a run that has an id, the developer can page once per `workflow_run_id`. The handler shouldn't treat `workflow_run.error` as the end of the run: it keeps tracking until `workflow_run.status_ended`, always the last status event, arrives, and marks the run finished then. Refused starts still need handling on `workflow_run.error`, where `workflow_run_id` is `null` because no run was created.